**Automating the EFS go-live gate**

*I'm scripting our Enterprise Frontier Safeguards (EFS) rollout: send harmless test requests to Claude, poll our bucket, and enable production traffic the moment an object shows up under `slab/`. See any problem?*

One step is missing: a delay. After the first new object appears under `slab/` or `safeguards-data/slab/` in the bucket your platform holds, wait 10 minutes before sending real traffic. The clock starts at that first new object, not when the test requests were sent. Have the script record when it first sees the object and enable production traffic only once 10 minutes have passed.